An investor reviewing small education startups asks whether an AI model can measurably change how much a lean team produces. Anthropic's case study of Super Teacher, an AI tutoring platform for elementary schools, reports two figures on this point. First, Claude made the company's engineering and content teams 2x more productive. Second, Claude automated 80% of the initial development work for software components. The second number covers only the initial stage: at Super Teacher, Claude generates initial code for educational games and interactive components, and human engineers review it before deployment. The investor should read both figures as results reported for one company in Anthropic's own customer story.